**Keeping one MCP tool deferred on an always-loaded server**

A user who sets `"alwaysLoad": true` on an MCP server in Claude Code gets its tools loaded into context upfront. The server's author can hold a particular tool back so it still waits for tool search, provided the server arrives through a plugin, an Agent SDK application, or the `--mcp-config` flag. Servers added in other ways load the tool upfront anyway. From v2.1.285, the author opts the tool out through its `_meta` object:

```json
{ "anthropic/alwaysLoad": false }
```